If the goal is for Claude to keep working while a build runs for minutes, switching Python code to `AsyncAnthropic` or `@beta_async_tool` is a look in the wrong place, as those concern async functions in the program. What achieves it is a change in the messages: reply to the call immediately with `status: "running"`, declare the wait tool, and send the build's result afterwards. The Claude Messages API calls that feature async tools.